**One combined export, three subsidiaries, one `--org`. Two thirds of the rows fail. Why?**

Each organization has its own Access Transparency transparency log (beta), and `axt-verify` checks one organization per invocation. Any event whose `organization_uuid` isn't the UUID given to `--org` fails with exit status `1`, so every row belonging to the other two child organizations is rejected.

Divide the export by organization, then verify each part under its own UUID:

```bash
axt-verify --org <child A UUID> events child-a-export
axt-verify --org <child B UUID> events child-b-export
axt-verify --org <child C UUID> events child-c-export
```

Take each child organization's UUID from the Claude Console, not from the Compliance API responses you are verifying.